**A conversation between two engineers about speed and spend**

Two colleagues share a Claude API service that drafts meeting summaries. One has used the claude-api skill before; the other is new to it.

**Dana:** The invoice went up this month. Should I run `/claude-api latency-optimize`?

**Ilya:** Only if the wait is the problem. That workflow cuts time per completed task. For lower spend the skill has a sibling workflow, `cost-optimize`, and its guide is `shared/cost-optimization.md`.

**Dana:** People complain about the wait too. I care about both.

**Ilya:** Then say so when you start the latency workflow. Once time and money both matter, each table it produces has a column for latency and a column for cost. And where a faster result depends on paying more, it shows alongside what the changes that add no cost achieve on their own.

**Dana:** Starting the whole service means bringing up the calendar connector. Can I get a timing for the summary request alone?

**Ilya:** Yes, with the probe. It's a script, `shared/latency-optimization/latency_probe.py`, that times a single request shape while the application stays off. To learn how to run it, look in `shared/latency-optimization/measuring.md` for "The probe - timing one request shape".

**Dana:** If the probe shows a shorter time, do we ship the change?

**Ilya:** Not on that alone. The current setup has to be timed beside the change in the same run, and our eval has to show that quality held. Without an eval, the change stays a proposal and the timing is labeled "quality not checked".